**Worked example: from a slow query to a safe migration with the PlanetScale plugin**

Suppose a developer has installed the PlanetScale plugin from the Claude marketplace and wants to speed up a production database. With installation complete, the developer can address PlanetScale resources through Claude in natural language. All five prompts below appear as examples in the plugin's listing; here they are arranged as one session.

The developer begins with data access. "List all databases in my PlanetScale organization" establishes which databases are available. "Find the slowest queries hitting my production database" points to the work that needs attention. If the slow query touches the users table, "Show the schema for the users table on the main branch" displays how that table is defined.

Next the session turns from retrieving information to asking for advice, which the plugin also supports. The developer asks, "Help me design an index strategy for this query pattern". Indexing strategies and query optimization are both among the subjects that, according to the listing, the plugin's database skills give Claude deep knowledge of.

Before changing the schema, the developer asks, "What's the best way to run this schema migration safely on PlanetScale?" The listing names production-safe migration workflows and online DDL operations as further skill areas. DDL, or data definition language, refers to statements that change a database's structure.

The listing names four more subjects that this session did not ask about: schema design, transaction handling, sharding patterns and VSchema setup.